While cleaning up analysis scripts, a biology postdoc named Amara lets Claude Code work in auto mode. She notices two differences after updating. She now gets a question in spots where she used to get a refusal, and the question she remembers about reading files outside her project never appears.

Both come from Claude Code 2.1.339. When auto mode's safety check can't run, auto mode now asks the user in more cases instead of refusing. This covers actions, and it covers new hosts that sandboxed commands try to reach.

The release also removed auto mode's one-time question before its first read outside the working directories. Amara can still keep Claude out of those locations, because this setting continues to block such reads:

```
permissions.blockReadsOutsideWorkingDirectories
```